**Q: We're a HIPAA organization and we'd rather leave Claude Science off. But several researchers have work in the old desktop app. Do we have to enable it so they can bring that work over?**

No. A HIPAA organization can let members add their work from the standalone Claude Science app, which has closed, without turning on Claude Science in Claude. There is a deadline: members can add their work until March 31, 2027.

Leaving it off is a choice your Owner can make separately. Claude Science is in beta, is not HIPAA eligible, and isn't covered under your Business Associate Agreement (BAA), so turning it on would be at the organization's own risk.